**Q: Am I right that a slow pass only gets half credit in the StockPilot eval score?**

Yes. The StockPilot workshop from Code with Claude 2026 grades its inventory agent on 12 tasks and computes the score as (PASS + ½·PASS-SLOW) / 12. A task marked PASS counts as one point, a task marked PASS-SLOW counts as half a point, and a failed task adds nothing. As a worked example, a run with eight PASS results and one PASS-SLOW totals 8.5, and 8.5 divided by 12 is about 71%.